DBHub, published as the `@bytebase/dbhub` package, is a Model Context Protocol (MCP) server that links Claude Code to a relational database such as PostgreSQL. It finds the database through the connection string you pass in its `--dsn` option. The database user named in that string should be read-only, so that the queries Claude runs have no way to modify data.

```bash
claude mcp add --transport stdio db -- npx -y @bytebase/dbhub \
  --dsn "postgresql://readonly:pass@prod.db.com:5432/analytics"
```